`ant auth login --profile admin --admin` signs Claude's `ant` CLI in with the `org:admin` scope, and it also makes `admin` the active profile, the one used by commands that name no profile. That change isn't limited to the shell where the command ran. Your other shells use `admin` too, so clients there that rely on the active profile, such as the `ant` CLI, can run as an admin until you switch back.